**Hand-writing a pinned tool for my server `example-mcp`. What does one entry need, and how do I spell the tool's name?**

Each entry in the `tools` array of an `mcp_toolset` has three fields: `name`, `description` and `input_schema`. Write `name` just as the MCP server lists it, with no server name attached. The toolset already identifies its server through `mcp_server_name`:

```json
{
  "type": "mcp_toolset",
  "mcp_server_name": "example-mcp",
  "tools": [
    {
      "name": "echo",
      "description": "Returns the text it receives.",
      "input_schema": {
        "type": "object",
        "properties": { "text": { "type": "string" } },
        "required": ["text"]
      }
    }
  ]
}
```

Pinning is a beta part of the Claude Messages API's MCP connector and requires `mcp-client-2026-09-15` or `mcp-client-2026-11-21`. Instead of typing entries by hand, you can copy them from the `mcp_tool_listing` block of an unpinned response.